**Availability conditions for Claude Code artifacts**

Claude Code artifacts are live, interactive pages that Claude Code publishes from a session to claude.ai, and they work only when every availability condition holds. There are six conditions: plan, authentication, model provider, organization policy, encryption keys, and surface (where the session runs). If even one is not met, Claude either writes a local HTML file or says that it cannot publish.